**The `model` field on a local session message**

`model` appears on each message in a Compliance API local session transcript (Claude Enterprise, sessions run on users' machines). On an assistant turn captured from the Claude API it names the model that served the turn, for example `"model": "claude-opus-5-6"`. It is `null` on user messages. It is also `null` on any assistant message whose `provenance`, the field marking exceptions to verified capture, is set. Client-asserted history and synthetic markers were not produced by a model, and the serving model is unknown for unavailable content.